A Claude Design request for launch graphics works best with several parts. It names each artboard (each format on the canvas), such as a LinkedIn square and a one-pager. It says which wording is approved and which file holds it, and asks Claude to cite the paragraph or line behind each item. It asks for a list of Claude's assumptions, including any wording that is Claude's own. Finally, it tells Claude that where an artboard needs something the files lack, it should say so on the artboard and leave the space empty.